A message like "Resets at 3:10 PM" tells a VS Code user of Claude Code when a usage limit resets, given as a clock time; the extension started presenting resets that way in Claude Code 2.1.312. That release also renamed the 5-hour window in usage limit messages. What used to be called the "session limit" is now labeled, in those messages and in VS Code, the "5-hour limit".